A manifest that doesn't say what a plugin does, who wrote it, or which release it is can still be submitted to the Claude plugin directory. The developer portal's validation report shows a warning, and fixing it isn't required for submission. Developers should decide on the final plugin name before they submit and increase the version number each time they release. The three `plugin.json` fields behind the warning are `description`, `author`, and `version`.